**Why routine `Bash` calls run without a prompt**

Routine tool calls, `Bash` among them, go ahead without asking in a Claude Code self-hosted environment (public beta, Team and Enterprise plans) because the default configuration pre-approves them. Most file edits in most cloud sessions can also proceed unprompted when the session is in Accept edits mode. The tool list and permission rules behind each session arrive with its work payload, and their sender is Anthropic's control plane.